**The Aiven plugin for Claude bundles one connector and two skills, correct?**

Yes. The Aiven plugin's page in the Claude marketplace shows three components under "What's included." The first is a connector named Aiven, which connects to `mcp.aiven.live`. The other two are skills. `aiven-getting-started` is meant to take an agent from zero to a working Aiven service, and it is for use when a user asks for a database or data service. `aiven-postgresql` covers fully managed, open-source PostgreSQL on Aiven. Together, the connector and the two skills make up a plugin for deploying managed databases, streaming and apps through Aiven.